A farm cooperative's developer must drive out to a member site and won't see a screen until afternoon. The Claude API service that texts crop advice to growers is slow, and he wants the investigation to proceed without him.

He can tell `/claude-api latency-optimize`: "find what you can, I'm out for two hours, keep it under fifty dollars". It asks nothing, since nobody is there to answer. The fifty dollars is consent to spend up to that amount and no more, and the two hours are a limit too. It says briefly what it will do, which credential variable and base URL the runs use, and what he will find. Changes are made in a temporary copy of the project and come back as patch files.

Had he named no budget, it would do everything unbilled and leave the paid part as one step ready to approve.